**Q: I'm new to the ip-legal plugin. What does its freedom-to-operate triage already know about my practice when it starts?**

Before triage, the `fto-triage` skill in the ip-legal plugin of Anthropic's claude-for-legal repository tells Claude to read your practice profile at `~/.claude/plugins/config/claude-for-legal/ip-legal/CLAUDE.md`. Claude pulls five things from it:

- **Role:** lawyer or non-lawyer, which changes the work-product header and the non-lawyer gate.
- **Registered in and enforce where:** these support a defensive-portfolio cross-check and jurisdiction defaults.
- **Patent outside counsel:** the roster entry is used for the routing step.
- **Integrations:** Solve Intelligence or any patent-research MCP determines which searches are available.
- **Decision posture:** this covers subjective legal calls.

The skill never concludes "does not infringe." It gives a structured first look at potentially blocking patents, not a freedom-to-operate opinion.